A founder who sells handmade candles wants short video ads that look like real customers talking to a phone camera. She hopes a single tool will film, generate and post them for her.

One option in the Claude marketplace on claude.com is a plugin called UGC Video Ads Skills - Automations.app. UGC stands for user-generated content, and the plugin offers 17 practical skills for authentic UGC video ads. Its listing sets a clear limit: "Instruction-only; no built-in publishing, recording, or media generation."

So the plugin fits the planning and writing side of her goal, such as briefs, scripts and caption plans. Recording the footage, producing any media and publishing the ads have to happen outside the plugin. She can get it through the "Add to Claude" link on its listing.